**Q: Did anyone at Tabnine put a number on how many Claude models big enterprises would end up with?**

Brandon Jung, Tabnine's VP of Ecosystem, did. In Anthropic's case study on Tabnine, an AI coding assistant that uses Claude, he predicted: "In a year, big banks and large companies will have 10+ different specialized Claude models." The statement is Jung's forecast, with "in a year" counted from when he made it, and it is not a measured result. It reflects Tabnine's broader vision of development teams using multiple specialized AI models for different coding tasks, with Tabnine aiming to be the intelligent interface orchestrating them.